**How to run the SPC drift check in the root-cause-capa skill**

These steps follow the root-cause-capa skill in Anthropic's Claude for Manufacturing plugin. SPC is statistical process control, and the skill uses it to find a process that still passes specification while clearly heading out of it. Its illustration is a run in which every part passed while the last forty measurements sat above the centreline and were trending. No individual inspection would flag that, and it is a different finding from a single bad part.

1. **Plot the data.** Chart the measured characteristic across the run and the runs before it, against computed control limits.
2. **Apply the standard run rules.** Looking only for out-of-limit points is not enough. Test for consecutive points on one side of the centre, for a sustained trend, and for points beyond two sigma. State which rule triggered.
3. **Print five rows in the figures block.** They are the centreline, the upper control limit (UCL), the lower control limit (LCL), the basis (individuals or X-bar, n points, which runs), and the run rule with its result.
4. **Print those rows even when nothing drifted.** A line such as "UCL 0.00207, no point beyond, no run rule fired" is the evidence that the check ran. Saying "drift was checked" with no limit shown does not show the work.
5. **Report against both kinds of limit and label each.** Control limits are not specification limits, and the skill calls confusing them the most common error in this area. The mismatch runs both ways: a process can be inside spec and out of control, or in control and producing scrap.